**Brightflag: how the company describes its platform**

Brightflag is listed in the Claude plugin marketplace, where it describes itself as "the intuitive, AI-powered Enterprise Legal Management platform that empowers corporate legal teams and outside counsel to unlock business growth." The wording is Brightflag's own. It places the product in the category of Enterprise Legal Management and names two groups of users: corporate legal teams and outside counsel. The same listing offers a plugin that connects Claude to Brightflag's matter, vendor and spend data.